# Case walkthrough: a customer reports that Claude clicks in the wrong place

A team running a Claude computer use integration hears from a customer that clicks are landing off target. The fault could lie in the harness (the team's code that captures screens and executes actions), in the screenshots, or in the model. Anthropic's computer use reference implementation, described in its May 13, 2026 guide, offers three side utilities for this kind of question: a trajectory viewer, a tool debug panel, and a localization playground. This case uses the last two.

To reproduce the failure in isolation, the team starts the localization playground:

```
uvicorn localize.server:app --reload --port 8001
```

A developer uploads an image of the problem screen and asks the model to point at the target. The playground renders the predicted coordinates on that image at display resolution and at native resolution. In Anthropic's words, this is "the fastest way to diagnose whether a click miss is a resize bug, a coordinate-scaling bug, or a genuine model error."

To check its own pipeline, the team launches the tool debug panel:

```
uvicorn debug.server:app --reload
```

This small web UI exercises each tool individually, so the developer can take a screenshot, capture click coordinates, type, scroll, and zoom. Those checks confirm whether screen capture and coordinate scaling are producing the expected results.

Anthropic presents all three utilities as optional. An integration can be built without them, and they serve the cases where logging, re-running, and reading transcripts is too slow a feedback loop.